**One route out of the sandbox for model-written MCP scripts**

Authorization and access control for model-generated code are enforced by the Model Context Protocol (MCP) host acting as broker, so everything the code sends or receives externally passes through it. A script that fetches logs or files tickets calls generated functions that the host relays to MCP servers, and the sandbox running it should not be able to reach the network directly. Among the security considerations for programmatic tool calling (code mode), this one is network isolation.